A sales director weighing whether reps should build their own automations asks how much time one person has actually recovered, and how that was counted. Shahboz Ibragimov, a business development representative on Anthropic's Japan team, gave his own estimate on October 16, 2026: his Nakama agent fleet on Claude Managed Agents saved him around 60 hours of work. He reached the figure by looking at the weekly log of what the fleet gets through and counting each task as the time it would have taken him to do manually. He said the freed time went to work that agents can't effectively do "(yet)": conversations with customers, outbound strategy, cross-functional projects, and helping teammates build their own fleets.